A research assistant normally builds gene lists by reading reviews and tallying mentions, and her supervisor wants that same method, only sooner. A steps-style prompt suits this: it writes the usual method out as instructions for Claude. The Claude Academy course AI Fluency for Scientists (beta) uses this example about primary cilia, the antenna-like structures on cells:

```
Search for recent review papers on primary cilia formation in human cells. List the genes they mention. Rank the genes by how many papers mention them. Give me the top 15 in a table, with a one-line reason and a citation for each.
```

Each sentence fixes one action, from the search to the ranking rule to the output format. She should expect her own method done faster, since steps have Claude do the job the way she would.